**Q: Suggested folder layout for SOX testing files?**

The audit-support skill in Anthropic's finance plugin organizes them by year and then by control area:

```
SOX Testing/
├── [Year]/
│   ├── Scoping and Risk Assessment/
│   ├── Revenue Cycle/
│   │   ├── Control Matrix
│   │   ├── Walkthrough Documentation
│   │   ├── Test Workpapers (one per control)
│   │   └── Supporting Evidence
│   ├── Procure to Pay/
│   ├── Payroll/
│   ├── Financial Close/
│   ├── Treasury/
│   ├── Fixed Assets/
│   ├── IT General Controls/
│   ├── Entity Level Controls/
│   └── Summary and Conclusions/
│       ├── Deficiency Evaluation
│       └── Management Assessment
```

Each year has ten folders. The skill expands two of them. Revenue Cycle holds a control matrix, walkthrough documentation, one test workpaper per control, and supporting evidence. Summary and Conclusions holds the Deficiency Evaluation and the Management Assessment.